A biostatistician reviewing a draft protocol wants to find the conditions under which the trial would end early, and to see which numbers are still hers to supply.

These are the stopping rules, and the clinical-trial-protocol skill in Anthropic's anthropics/healthcare repository sets out three kinds in its guidance for protocol Section 10.6, "Safety Oversight". Safety rules cover excess serious adverse events (SAEs), specific Grade 4 toxicities, and deaths above a threshold. The safety values are left open for each protocol:

```
Excess SAEs ([threshold-fold increase]), specific Grade 4 toxicities (>[X]%), deaths exceed threshold
```

The futility rule has a stated number: conditional power below 20%. The efficacy rule applies when results cross a pre-specified boundary. She must still set the safety thresholds, and the skill's README states that generated protocols do not substitute for professional biostatistician review.